**When the evidence is in Jira or ServiceNow**

Some audit evidence is held in a ticketing system instead of a local folder. Change management and incident response records may sit in a web tool such as Jira or ServiceNow, and a team may want, for example, the last 6 months of change requests pulled into a summary document showing that its change management procedure is followed. For web-based tools like these, use Claude in Chrome, which lets Claude read the records directly from the browser.